Someone whose use of AI in security has gone no further than reading reports and sorting alerts fits the audience Anthropic names for one of its workshops. So does someone who is new to applying AI to security work. Both kinds of attendee are the target of "Cyber at the Frontier, Level 1: Defend at the Speed of AI," which gives hands-on practice with Claude.